A computational biologist re-predicted two hundred binder–target complexes and needs a pass mark for how confident the model is about the interface. He also ran a second structure predictor and wonders whether the same number applies there.

The thresholds reference of Anthropic's binder-gauntlet skill gives the convention: an AlphaFold2 (AF2) interface predicted aligned error, written "pAE_interaction", below 10. It comes from Bennett et al. (Nat Commun 2023), who ran AF2 with a target template plus initial guess and reported "sharp increases in success rates for designs with pAE_interaction < 10". RFdiffusion's in-silico success definition uses the same mark.

His second question has a different answer. The < 10 mark is calibrated for AF2 with initial guess, and other predictors' PAE values have not been calibrated this way. He can apply it to his AF2 initial-guess runs, but it has no such calibration for the other tool.